Halfway through configuring an agent for a car-wash loyalty app, the developer has listed GitHub's server address and considers the hookup finished. The agent's list of tools still mentions only the built-in ones.

A Claude Managed Agents setup for GitHub names an MCP server in two places. The `mcp_servers` entry says where the server is and gives it a `name`. A second entry, of type `mcp_toolset`, goes in the agent's `tools` list and refers back to that name through `mcp_server_name`. In the Python SDK (beta):

```python
agent = client.beta.agents.create(
    name="GitHub Agent",
    model="claude-opus-5-6",
    mcp_servers=[{
        "type": "url",
        "name": "github",
        "url": "https://api.githubcopilot.com/mcp/",
    }],
    tools=[{"type": "mcp_toolset", "mcp_server_name": "github"}],
)
```

The value `"github"` is the same string in both entries. The loyalty app's agent keeps its `agent_toolset_20260401` entry beside this one, and the server's OAuth credential arrives at session creation through `vault_ids`.